A release job for a sales team's proposal plugin sometimes fails with a 409 and sometimes with a 400 when it switches members to a new build. The organization has content scanning turned on in claude.ai.

While scanning is on, the Claude Enterprise Plugins API uses a version's `content_scan` to decide whether members can get the plugin while that version is served, and what a request to serve it (`POST /v1/organizations/plugins/{plugin_id}`) returns:

| `content_scan` | Withheld? | Request |
| --- | --- | --- |
| `null` (never scanned) | No | Allowed |
| `status` `completed`, `assessment` `pass` or `warn` | No | Allowed |
| `status` `processing` | Yes | `409 scan_pending` |
| `completed`, `fail` or `unknown` | Yes | `400 scan_failed` |
| `errored`, `reason` other than `scan_unavailable` | Yes | `400 scan_failed` |

The 409 means the scan is still running, so the job can read the version until its status changes.